An agreement inside a company passes through several stages: a salesperson asks for it, it is triaged, reviewed, and negotiated, and then it is stored and monitored over the long term. Moving agreements along that whole path is the job of a capability that the legal AI company Spellbook calls autonomous contract management. Anthropic's customer case study on Spellbook reported it as a recent launch.